**Q: I assumed Claude would only give me a text summary in the chat. Can it make an actual spreadsheet my team can update?**

Yes. In Claude.ai you can ask Claude to build the project status tracker as an Excel file and name the features you want in it. Four that suit status tracking are visual status indicators, cell comments that hold context from the original sources and appear when you hover over a cell, dropdown menus for status and priority so updates are easy, and data bars that show progress visually. It also helps to state the goal, for instance that the tracker should make it obvious at a glance where the problems are and who needs help.